**One plugin for testing, debugging, brainstorming and skill authoring**

Subagent-driven development with built-in code review, systematic debugging, brainstorming, test-driven development and the ability to author new skills are all offered together in a single Claude Code plugin. That plugin is called Superpowers. Its entry in the Claude marketplace describes these skills as composable and presents them as parts of one skills framework.